"Add from Google Drive" is the option that brings a Drive file into a Claude chat. Click the plus sign in the chat interface, select "Add from Google Drive," and then either search recently accessed documents or paste the document's URL. When the message is sent, Claude accesses and processes the document to inform its response. One chat can hold multiple files, but they must fit within the conversation's context window.